**I have an Admin API key for our Anthropic organization, so I assumed it would cover listing service accounts. It's an admin operation, right?**

That key won't work here. The Claude API's List Service Accounts endpoint, `GET /v1/organizations/service_accounts`, does not accept Admin API keys. It requires an OAuth access token with the `org:admin` scope.

You have two ways to get such a token: run `ant auth login --scope org:admin`, or use a workload identity federation rule. Once you hold the token, send it as the Bearer credential in the `Authorization` header of your request. If your script currently puts an Admin API key in that header, replace it with the OAuth token.